After attaching a Google Cloud KMS key to a Claude Platform workspace, an admin may want evidence that Anthropic is calling it. The Claude Console's **Workspace settings updated.** message follows the attachment, and the calls to the customer-managed encryption key (CMEK) become visible after the key takes effect. Turn on Cloud KMS Data Access audit logs for Data Read and Data Write beforehand, since they start out disabled. The calls themselves appear in the cloud provider's audit log.